New original writing, a modification to an existing work, and an addition to an existing work can all fall under the license terms of Anthropic's k12-teacher-skills project. The conditions are that the material is an original work of authorship, that it is submitted intentionally, and that it is meant for inclusion in or documentation of a product Anthropic owns or manages (the "Work"). Material meeting those conditions is a "Contribution" in the project's Individual Contributor License Agreement, version 2.2.